Apple Foundation Models, among Anthropic's libraries, is a Swift package that makes Claude available through Apple's `LanguageModelSession` API. OpenAI SDK compatibility sits in the same category and lets developers use Claude through the OpenAI SDK surface. In both cases Claude is exposed through another framework's API instead of the Messages API directly. Neither one is a general-purpose Messages API client, a role that belongs to Anthropic's client SDKs.